# How to run phase 2 of "How We Claude Code"

"How We Claude Code" is a workshop sample in Anthropic's GitHub repository anthropics/cwc-workshops. It walks through an AI-assisted product development workflow in three phases, and phase 2, `phase-2-planning`, is the design step. The sample is not maintained and does not accept contributions.

**1. Produce the spec first.** Phase 2 builds on phase 1, an interview-driven brainstorm that yields a product spec for a no-account, link-based bill-splitting app. Phase 1 ships only as a prompt, so you run it yourself to get the spec.

**2. Open the prompt.** Phase 2 also ships as a prompt only, and you reproduce the design explorations by running it. The file is `how-we-claude-code/phase-2-planning/PROMPT.MD`, and its instruction reads:

```
Read ../phase-1-planning for its spec file, then help me figure out the overall design of this app. Explore 4 different designs, and create a set of HTML files with important screens for each.
```

**3. Check the path.** The prompt tells the AI to find the spec in `../phase-1-planning`, but the workshop README calls the phase 1 folder `phase-1-exploration`. Because the two names differ, confirm where your spec file actually is before you run the prompt.

**4. Run the prompt.** The order of work is set by the wording: the AI reads the spec, then helps you work out the app's overall design. It is asked for 4 different designs, each with its own set of HTML files covering the important screens.

**5. Compare the results.** According to the README, the four directions are divergent and are rendered as static HTML mockups, intended for side-by-side comparison.